Someone applying to product management, design and research positions at once needs a different emphasis in each application. Deciding what to put forward for each role is easier with a record of past work to pull from. Given a skills portfolio log, meaning the evidence bank of projects, skills and achievements built during career planning, Claude can show how to adapt the resume for every one of those roles and what to stress in each version.